**Lowering the bill for Claude Code in GitLab pipelines**

To spend less on runner minutes and tokens with the beta Claude Code GitLab CI/CD integration, start by limiting concurrency so parallel runs stay under control. Word each `@claude` mention specifically, for example `@claude fix the TypeError in the user dashboard component`, so Claude avoids unnecessary turns. Then cap how long a job may run and how many iterations Claude may take, using the GitLab job keyword `timeout` (such as `timeout: 30m`) and the CLI flag `--max-turns`.